**Can the Claude apps gateway send requests to more than one provider, say Bedrock with a fallback somewhere else?**

Yes, it can. The Claude apps gateway, Anthropic's self-hosted control plane for Claude Code, routes inference to the Claude API, Amazon Bedrock, or Google Cloud, and failover between providers is available as an option. The gateway holds your organization's upstream credential, the one used to access the inference provider, while developers sign in through your identity provider. One condition matters when choosing routes: inference traffic and usage data go to Anthropic only if you configure the gateway to use the Claude API.